While preparing a seminar on how online communities handle misbehavior, a sociology lecturer noticed a four-step scale of penalties in the Code of Conduct of anthropics/claude-code-playground, Anthropic DevRel's GitHub playground of Claude Code setups, skills and demos. He wanted to tell his students where that scale came from.

The scale is called the Community Impact Guidelines. Community leaders follow it to decide the consequences of a violation, and its steps are Correction, Warning, Temporary Ban and Permanent Ban. According to the file CODE_OF_CONDUCT.md, these guidelines were inspired by Mozilla's code of conduct enforcement ladder, which it links at https://github.com/mozilla/diversity. The credit is separate from the one for the Code of Conduct as a whole, which is adapted from the Contributor Covenant, version 2.1. For the penalty steps in particular, the lecturer's citation goes to Mozilla.